**Added the TXT record for my Linked billing app, clicked Check, still says Not proven. Did I break something?**

**Not proven** means the DNS change hasn't taken effect yet, which can take up to 48 hours. For a Linked billing app (Claude Platform OAuth, beta), close the dialog box in the Claude Console and return later.

What you do then depends on where you were. If you were publishing, start publishing again. If you were editing a live app, repeat the same edit. The Console hands you the same record until that record expires, 30 days after it was first displayed, so the TXT record you already added remains the one to use during that time.